**Does Claude Desktop keep any record of its SSH connections? Where do I find it?**

Yes, the file is `ssh.log`, Desktop's record of the SSH connections it makes. Open **Help > Troubleshooting** and choose the item that matches your operating system:

* On macOS, select **Show Logs in Finder**.
* On Windows, select **Show Logs in File Explorer**.
* On Linux, select **Show Logs in File Manager**.

Desktop then writes a zip file of its logs to your Downloads folder. Before you share anything from it, read through the files, because names and other details from your environment can appear in them.